Two bug reports reach the maintainer of a museum audio-guide generator. In the first, a curator submits criteria for a finished script and nothing seems to happen for minutes. In the second, the same submission fails with a 400 error.

Both follow from session status in Claude Managed Agents with async tools (beta, header `managed-agents-2026-04-01`). The criteria travel as a `user.define_outcome` event, which sets a defined outcome for later evaluation.

- While the session is `running`, the event waits until the turn ends. An outcome evaluation waits for the end of the turn as well. That explains the delay.
- While the session is at `requires_action`, the event is rejected with a 400 error. That explains the failure.

The app should check the status first and hold the curator's criteria rather than send them at `requires_action`.